Some choices in a competitive analysis deck are open to judgment: how many competitor categories to use, which dimensions to compare and, where the user is silent, slide titles, visualization type, competitor count and rounding. Others are fixed. A user's stated titles, section names and values are reproduced exactly, a requested chart stays a chart and a requested table stays a table, nothing the user listed is dropped, titles must not overflow and elements must not overlap. This strict-versus-flexible split is set out for Claude in the competitive-analysis skill of Anthropic's anthropics/financial-services repository.